**The agent says it was approved**

A call to your custom refund tool arrives with a note from the agent saying that a supervisor agreed. Storing that note as the approval would let the agent's own words authorize the payment. The entry should come from the supervisor instead. For any custom tool that performs a risky step in Claude Managed Agents (beta) with async tools, which let the agent call tools from scripts, the rule is that approval records are populated by the approver and never from agent-sent content.